Shell or JavaScript is a matter of preference when a GitHub Actions step retrieves the OIDC identity token that Workload Identity Federation exchanges for Claude API access. One step is enough, and either version here leaves a JWT for the audience `https://api.anthropic.com` in `/tmp/gha-jwt`. The JavaScript option is `core.getIDToken`, run as the `script` of an `actions/github-script@v8` step:

```javascript
const fs = require('fs');
const token = await core.getIDToken('https://api.anthropic.com');
fs.writeFileSync('/tmp/gha-jwt', token);
```

The shell option is curl against `$ACTIONS_ID_TOKEN_REQUEST_URL`:

```bash
curl -sS -H "Authorization: Bearer $ACTIONS_ID_TOKEN_REQUEST_TOKEN" \
  "$ACTIONS_ID_TOKEN_REQUEST_URL&audience=https://api.anthropic.com" \
  | jq -r .value > /tmp/gha-jwt
```